One mistaken click on a deletion prompt in Claude Cowork can cost the file, even though Claude asks before every deletion. For a document that can be regenerated, a fresh copy solves the problem. For a past client deliverable, a contract nobody will re-issue, or anything else the user would be sorry to lose, the protection is a backup made before the work starts. That copy belongs outside Cowork's reach: on a disconnected drive, in cloud backup, or in a separate folder.